Protecting participants' rights and well-being, keeping reported trial data "accurate, complete, and verifiable," and keeping trial conduct compliant are the stated purposes of site monitoring. Compliance here is measured against the currently approved protocol or amendments, ICH GCP (International Conference on Harmonisation Good Clinical Practice) and applicable regulatory requirements. This rationale opens Section 10.1.7, titled Clinical Monitoring, of the NIH/FDA protocol template for Phase 2 and 3 trials, which ships as an asset of the clinical-trial-protocol skill in the anthropics/healthcare repository on GitHub.